Every Monday, grant writer Oksana pastes the same note into a new task: short paragraphs, British spelling, the background of her current project.

Memory in Claude Desktop on third-party (3P) covers this. During tasks, Claude writes short Markdown files recording what it has learned about the user, such as working preferences, project context, and corrections, and reads them at the start of subsequent sessions.

Where memory applies depends on the version and the kind of session. In Claude Desktop 20.3155.0 or later, Claude also reads and writes these files in Chat conversations outside a project, except in Claude for Government. In a scheduled task in the Claude tab outside a project, Claude can read the files but doesn't save to them. Oksana should therefore state her preferences in an ordinary task, since such a scheduled task won't record them.